**Turning off agents-md**

agents-md, the Claude Code plugin that reads `AGENTS.md` as project instructions, is listed among the built-ins in `/plugin`, and a person can turn it off there. With it off, the engine reads `CLAUDE.md` alone. No hooks setting or CLI mode disables it: `disableAllHooks`, `allowManagedHooksOnly` and `--bare` govern settings hooks and installed plugins, and built-ins fall outside their scope.